**Is there a short checklist for writing a Zoom Team Chat webhook handler?**

The Team Chat webhook guide in the partner-built Zoom plugin for Claude lists five best practices for the endpoint that receives Zoom's chatbot events:

1. Always verify signatures, because an unverified endpoint is vulnerable to fake webhooks.
2. Respond quickly, since Zoom expects a 200 response within 3 seconds.
3. Handle all events gracefully, with a `default` case that logs an unsupported event and still returns 200.
4. Log webhook activity, including the event name, a timestamp, `payload.accountId` and `payload.userId`.
5. Use environment variables for secrets, reading the token from `process.env.ZOOM_VERIFICATION_TOKEN` rather than hardcoding it.